**Pre-flight checklist: leaving `/claude-api hillclimb` to run while you're away**

An unattended round is one in which the loop edits your Claude-powered app and re-runs the eval with nobody watching. Go through these items before the first one.

- [ ] **You have seen the exact runner command and allowed it for the session.** Otherwise a permission prompt can stall a round until you return.
- [ ] **The allowlist entry covers that command and nothing else.** This entry is the loop's security boundary. Whatever the command executes runs under your standing approval.
- [ ] **The runner's dependencies are pinned.** Use a lockfile and `npm ci`.
- [ ] **The background `Bash` call has a `timeout` long enough for the run.** The normal maximum is 7200000 ms, which is two hours. A 50-minute eval launched with no `timeout` may never finish in one go, since such a command may be stopped after 30 minutes.
- [ ] **`--approve-harness` appears nowhere in what the round executes.** The eval scaffold has a harness-integrity gate that notices edits to listed harness files. If a round changes one, by accident or by following a proposal from the analyzer subagent, the next run stops until you have reviewed the diff and approved it. Running that flag is your job, never an unattended round's.
- [ ] **You know where to check status.** Every 30 seconds the scaffold's runner prints `k/N done ... ~Ns left` and mirrors the line to `vN/progress.txt` in the current round's directory. Read that file, or ask for a status and expect a one-line answer drawn from it.